**Q: I heard that people have run Claude Code inside Warp's terminal millions of times. Is that true?**

Yes. According to Anthropic's Warp case study, Warp's terminal had run 10 million Claude Code sessions to date, and over 400,000 sessions were being run each week. The 10 million is a cumulative total as of that case study, while the 400K+ figure is a weekly rate. Both numbers count sessions of Claude Code, the coding agent, running inside Warp's terminal. They are separate from the count of conversations with Warp Agent, Warp's own agent, which the case study put at 40 million.